**Q: Getting `Can only use --worktree in a git repository` from Claude Code. Fix?**

The fix depends on what kind of directory you're in and whether you need a worktree (an isolated working copy with its own branch) at all:

- **The folder has no version control.** Run `git init` there, create a first commit, and then retry `claude --worktree`. Don't skip the commit.
- **The folder is a checkout of another version control system**, such as SVN or Mercurial. Set up the hook that the error message suggests. A `WorktreeCreate` hook supplies custom creation logic in place of Claude Code's default git behavior.
- **You only want Claude to work in this directory.** Start Claude without `--worktree`, and it works on the files there directly.